**Worked Example: A Sales Day at Anthropic With the Claude Cowork Sales Plugin**

The sales plugin used at Anthropic captures how the team's best sellers work in five skills: morning briefing, call prep, post-call follow-up, competitive intelligence and asset creation. The walk-through below arranges them along a working day, with timings as Anthropic reports them.

**Start of day.** The morning briefing organizes the day in about two minutes.

**Between calls.** Call prep gathers the full account context into one brief. Research that took thirty minutes by hand now runs in the background while the rep is on the previous call. Competitive intelligence tracks what is moving in the market, and asset creation generates custom collateral on demand.

**After a call.** Post-call follow-up drafts the email and updates the opportunity. One rep built his own skill that auto-updates Salesforce opportunities, filling in every required field and writing the description, use cases, notes and next steps. At first every update passed through a validation step. He removed that step only after enough manual checks confirmed Claude was getting it right. Anthropic describes five levels of Claude Cowork adoption and calls this progression, running a skill supervised and then running it scheduled, the Level 2 to Level 3 move. It says the change saves hours per week.

**When a ticket is needed.** The rep copies the customer's Slack thread into Claude Cowork and asks it to summarize the thread, create the ticket and post it to the finance-tickets channel after approval. Anthropic puts this at thirty seconds versus three to five minutes.

**Cleanup.** A teammate once used Claude Cowork to bulk-correct a field that was wrong across hundreds of Salesforce records.